Halfway through setup instructions written for Claude Platform, the developer of a video-captioning service realizes that her traffic runs on Amazon Bedrock. She wants studios to use Claude Fable 5.2 while their safety data stays in a bucket that her company or the studio holds.

That feature is Enterprise Frontier Safeguards (EFS), which for customer traffic is in beta on select models. Its main setup steps apply to Claude Platform, and other platforms take different routes:

- Amazon Bedrock has its own steps for applying and setting up EFS, and she should switch to those.
- Claude Models on Google Cloud (Google managed) has separate Google Cloud setup steps for platforms.
- Claude Models on Google Cloud (Anthropic managed) and Claude Platform on AWS follow the setup for other platforms.
- On any other platform where EFS can be offered, the company contacts its cloud provider's account team.